**I'm new to Anthropic's claude-for-legal repo. When I run the regulatory-legal `/policy-redraft` skill, where does the draft actually get saved? I assumed it lands next to my policies.**

It shouldn't land there. The `/policy-redraft` skill, which drafts a marked-up policy fix for a regulatory gap, tells Claude not to write to the policy library source directory, the folder where your policy documents live.

If a matter workspace is active, the skill instructs Claude to write the redraft there. A matter workspace is the plugin's per-matter folder for context and outputs. With no active workspace, Claude is told to use the current working directory or a location that you name.